The `effort` parameter in the Claude API guides how deeply Claude thinks, but it does not guarantee any token count. A hard ceiling on thinking costs comes from a different parameter, `max_tokens`, which limits the total output of a request with thinking and response text counted together. Because the two share one allowance, the value has to be high enough for both. A response that reaches the cap stops and reports:

```text
stop_reason: "max_tokens"
```